The counts vs genes scatter plot compares each cell's total counts with its number of detected genes, with points colored by MT%, the percentage of counts from mitochondrial genes. According to the scverse quality control guidelines in the single-cell-rna-qc skill of Anthropic's bio-research plugin, it should show a strong positive correlation, with R² > 0.8 being typical. Points that deviate from the trend may be outliers, and cells with high MT% often cluster at low counts and low gene numbers.